`.claude/settings.json` is Claude Code's shared project settings file, stored in the `.claude` folder inside a project. Once it is committed to the repository, everyone who clones that repository receives the same permissions, hooks, and plugin settings. Two limits apply. Part of the committed configuration does not take effect until each teammate trusts the folder, and a few keys never take effect when they come from a repository file. Any teammate can still override the shared values for themselves in their own `.claude/settings.local.json`.